**Creating and deleting a file in Zoom Docs**

To make a new file through the Zoom Docs API, an integration sends a POST request to the files path. To delete one, it sends DELETE to the path that carries the file's ID:

```
POST https://api.zoom.us/v2/docs/files
DELETE https://api.zoom.us/v2/docs/files/{fileId}
```

The Zoom Docs inventory in the Zoom plugin of Anthropic's knowledge-work-plugins repository summarizes these as "Create a new file" and "Delete a file". The first has the operation ID `CreateDoc`, and the second is named `DeleteFile`.